The social-content-engine skill in Anthropic's Small Business plugin separates what travels from what does not when a post is repurposed, meaning adapted from one channel to another. The photo, the brand treatment and the core claim travel. Caption length, hashtag count and register do not. As the skill puts it, "LinkedIn copy that reads like an Instagram caption is the tell that a post was pasted across channels."